**One of my teammates understands the problem better than the lead does. Can I make it the new lead?**

You can't. In agent teams, an experimental Claude Code feature where several sessions work together, the lead is fixed. The main session is the lead for its lifetime, and there is no way to promote a teammate to lead or to transfer leadership. The lead stays responsible for coordinating work, assigning tasks and synthesizing results. You can, however, talk to any teammate directly without going through the lead, and teammates communicate directly with each other.